**What format are the dates on `anthropic_rbac_group`?**

Both are Strings that hold RFC 3339 timestamps. In the Anthropic Terraform provider (`anthropics/anthropic`, public beta), the `anthropic_rbac_group` data source has two time attributes. `created_at` records when the RBAC (role-based access control) Group was created, and `updated_at` records when the group was last updated. Each is read-only, so you read them after supplying the group's ID in the required `rbac_group_id` argument.

```hcl
data "anthropic_rbac_group" "example" {
  rbac_group_id = var.rbac_group_id
}

output "group_last_updated" {
  value = data.anthropic_rbac_group.example.updated_at
}
```